**Q: To track iterations, I want to bump the frontmatter from `name: financial-skill` to `name: financial-skill-2` when I upload an update. Fine?**

That breaks a versioning rule for custom Agent Skills on the Claude API: the `name` in a new version's `SKILL.md` must match the name the Skill already has. If the Skill exists as `financial-skill`, every later version keeps `name: financial-skill`.

A suffix isn't needed to tell iterations apart. Each call to `client.skills.versions.create` in the Python SDK produces an auto-generated version ID such as `skver_01AbCdEfGhIjKlMnOpQrStUv`, and you can put that ID in the `version` field of a `container["skills"]` entry to select that iteration. Upload the full file set with each version, since omitted files are not carried over.